**Q: Users of my Claude-powered assistant stare at a blank panel until each tool-calling turn finishes. The SDK's tool runner drives the loop. Can I get output sooner?**

Yes, enable streaming on the runner. The tool runner is the beta SDK helper that runs your tools when Claude calls them and manages the request/response cycle. Without streaming, your code waits for a turn's complete response before it can display anything. With streaming enabled, every iteration of the runner yields a stream object, and you iterate that object for events, so each turn's response is processed incrementally.

Streaming works with the tool runner in the Python, TypeScript, C#, Go, Java and Ruby SDKs. It is not currently available with the PHP tool runner, and the Rust SDK has no tool runner.